**`invalid_grant` in the unknown-agent test**

`invalid_grant` is the `answer` value that self-hosted Claude Managed Agents servers must log when a workload authorization grant (beta) is tested with an agent the authorization server doesn't know. The test keeps the same MCP server entry and the same vault as the successful run, changing only the agent. Search your servers' logs for that session's ID; the match must show a `cause` of `grant_refused` together with the `answer` of `invalid_grant`.